Not every API request that Claude Code makes shows up among the messages a TypeScript Agent SDK application receives. When a session produces a `/context` result, Claude Code sends token-counting API requests to work out the figures, and these stay out of the message stream. What the application does get is their outcome: the `context_usage` field on the assistant message, typed `SDKContextUsage` (exported in Agent SDK v0.3.232 and later).